A developer browsing a video skill for Claude Code finds an entry for a model that animates one still picture. She wants to know whether it is a main option or a side one before she builds on it.

The entry is the model card for Seedance 2.0 Image-to-Video in the QuickDesign skill, which lives in the anthropics/claude-plugins-community GitHub repository. Its front matter includes these fields:

```yaml
slug: seedance-2.0-i2v
category: video_generate
provider: fal | kie
status: niche
```

The slug is the identifier used in QuickDesign CLI commands, the category places the model under video generation, and the provider is fal or kie. The status answers her question. The card calls it a "Niche model — almost never the right pick for UGC," meaning user-generated-content video, and says defaults must come from `seedance-2.0-r2v`, the reference-to-video model, instead.